Kenji has ten test questions with checked answers for the connector he built between an AI model and his team's discussion forum. They sit in a spreadsheet, and he needs to know what file format to put them in.

Anthropic's mcp-builder skill, in the anthropics/skills GitHub repository, guides the creation of MCP (Model Context Protocol) servers, which let LLMs use external services through tools. Its evaluation output is an XML file. The root element is `evaluation`, which contains `qa_pair` elements, and each pair holds one `question` and one `answer`. The skill's example:

```xml
<evaluation>
  <qa_pair>
    <question>Find discussions about AI model launches with animal codenames. One model needed a specific safety designation that uses the format ASL-X. What number X was being determined for the model named after a spotted wild cat?</question>
    <answer>3</answer>
  </qa_pair>
<!-- More qa_pairs... -->
</evaluation>
```

Kenji would write one `qa_pair` per spreadsheet row.